The `tres-upload-tx-header-validation` skill in the TRES Finance plugin for Claude Code is written to prevent one common mistake in bulk transaction upload CSVs: using programmatic snake_case headers, meaning lowercase keys joined by underscores. TRES Finance rejects a header row like the one below, because it wants display names such as `Organizational Wallet`.

```
year,month,day,time,wallet_address,third_party,network,direction,type,asset_identifier,amount,fiat_value,fiat_currency,hash,transfer_id,function_name,method_id
```